**Does the Zoom plugin project have a code of conduct?**

Yes, a short one is part of CONTRIBUTING.md for the partner-built Zoom plugin in the GitHub repository anthropics/knowledge-work-plugins. It makes four requests of people who contribute to the Zoom Developer Platform Agent Skills. Contributors should be respectful and constructive, and they should focus on improving the documentation. They are also asked to credit sources appropriately. The last item reaches beyond the repository itself: contributors are to follow Zoom's developer terms of service.